**Q: Hi! I've got Claude producing summaries of sublease agreements and they look fine to me, but my team wants something more rigorous than "looks fine." How should I set up the testing?**

Use a mix of methods. The Claude Cookbook guide "Summarization with Claude" (August 7, 2024) evaluates summaries by combining three kinds of checks: automated metrics (ROUGE scores, a traditional empirical measure, are one example), regular expressions (text patterns matched against the output), and task-specific criteria. It notes that the most effective approach often involves a tailored combination of techniques suited to the particular summarization task at hand. The reason is that summary evaluation often lacks clear-cut, objective metrics, and ROUGE has limits on coherence, factual accuracy and relevance. For your subleases, choose criteria that reflect your audience and the level of detail they want.